Popular roles can draw an overwhelming number of applications, which makes efficient matching of quality candidates to jobs difficult. One executive put a figure on it: "over 800 applicants might apply to a role, and only 10% are real." The words are those of Braintrust's Chief Product Officer, Elena Luneva, quoted in Anthropic's case study about her company's use of Claude for recruiting.